**`elst_`, `uprof_` and `bewo_` prefixes in EFS onboarding**

`elst_`, `uprof_` and `bewo_` each mark a different Anthropic object that a platform handles while onboarding an end customer to Enterprise Frontier Safeguards (EFS) on Amazon Bedrock.

| Prefix | Object |
| --- | --- |
| `elst_` | An eligibility list |
| `uprof_` | A user profile, which identifies the end customer to Anthropic |
| `bewo_` | The ID returned when a Bedrock project is successfully linked to a user profile |

They appear in that order during onboarding: the list is checked, the profile is created, and the project is linked.